Docker isn't installed on Aiko's laptop, yet she wants the hooks and MCP servers in her Claude Code sessions confined along with the shell commands. She had been writing wrapper scripts around each server by hand.

The `@anthropic-ai/sandbox-runtime` package, called the sandbox runtime, replaces that workaround. It takes a whole process and wraps it in Seatbelt or bubblewrap isolation, the very mechanisms behind Claude Code's built-in Bash sandbox. When Claude Code is launched through it with `srt claude`, the limits apply to the session's tools, its hooks, and its MCP servers, in addition to shell commands.

Aiko should keep in mind that the sandbox runtime is a beta research preview. Its configuration format may change as the package evolves, so a settings file that works today might need updating later.